A developer for a community choir's Windows rehearsal app needs the director to switch on sound, silence a singer during a solo, bring that singer back, and see the screen update when someone's sound changes.

Audio in the Zoom Video SDK for Windows follows the SDK's 3-step pattern: get a singleton, implement the delegate, subscribe and use. The partner-built Zoom plugin's guide "SDK Architecture Pattern" (anthropics/knowledge-work-plugins) applies it like this:

```cpp
// Get singleton
IZoomVideoSDKAudioHelper* audioHelper = sdk->getAudioHelper();

// Use
audioHelper->startAudio();
audioHelper->muteAudio(user);
audioHelper->unmuteAudio(user);

// Events arrive in delegate
void onUserAudioStatusChanged(...) override { }
```

The developer fetches `IZoomVideoSDKAudioHelper` from `sdk`, calls `startAudio()` to begin, and passes a user to `muteAudio` or `unmuteAudio`. Audio events arrive in `onUserAudioStatusChanged`, a callback of the app's `IZoomVideoSDKDelegate` subclass, where the display can be updated.